Holding Claude API spending to $300 a month is possible for a Start tier organization, whose tier cap is $500 USD, but choosing $600 is not, since a limit of one's own cannot exceed the tier's cap. The steps are to open `platform.claude.com/spending/spend-limits` in the Claude Console, click **Set limit** or **Adjust limit**, and enter the amount. The setting being edited is the organization's **Monthly spend limit**.